`read:compliance_org_data` is the Compliance API's scope for organization metadata (names, types, roles, and groups) and effective settings. While the Compliance API is on, it also grants every `GET` endpoint of the Plugins API, which serves Claude Enterprise organizations. A Compliance Access Key can therefore read plugins without a second key. The scope grants neither marketplace validation nor any write.